If an MCP tool's error message reaches Claude in Claude Code with its middle missing, truncation is the cause. Error text over roughly 11,000 characters is cut to its opening 5,000 and closing 5,000 characters, joined by a marker giving the count of removed characters. This applies to calls that complete in the foreground, where the result's text is passed to Claude as the error message because the tool flagged it with `isError: true`.